Satispay paired its Claude Code rollout with cultural changes, according to Anthropic's case study. The Italian payment company added AI proficiency to its engineering performance framework and made one operating rule explicit: engineers own what lands in the repository. Chief Technology Officer Fabio Rapposelli stated the principle behind the rule in one sentence: "The model is an accelerator, not an authority."